**If I list a skill in `container` on my first Claude Messages API call, is that all the setup? I left `tools` empty.**

No. Agent Skills (packaged instructions and files such as Anthropic's `pdf` skill) need two parameters, and both belong on every request that uses skills, not just the first:

```python
container={"skills": [{"type": "anthropic", "skill_id": "<id>", "version": "latest"}]},
tools=[{"type": "code_execution_20260521", "name": "code_execution"}],
```

The `skills` list selects which skills are available inside the execution container. The `tools` entry supplies code execution, which is how skills actually run there. Pass both to `client.messages.create(...)` in the Python SDK, replacing `<id>` with a skill ID such as `pdf`. No beta header is needed.